When Claude Tag is connected to an authorization server through **Federated agent access**, the token goes to that one server and nowhere else, which means its audience has to identify that server. An audience on a different host from the token endpoint is therefore refused, and so is a URL that isn't HTTPS. With a token endpoint of `https://auth.example.com/oauth2/token`, a value such as `https://auth.example.com` sits on the matching host. This rule governs the **Issuer URL** field of the **Connect an authorization server** dialog, which can also be left empty.